Enriching a person costs 1 Apollo credit, and the user is meant to hear this before the credit is spent. The enrich-lead skill in the partner-built Apollo plugin for Claude Code and Cowork builds that order into its instructions: Claude gives the credit warning, then enriches the person. The tool it calls for the enrichment is `mcp__claude_ai_Apollo_MCP__apollo_people_match`.